**If I serve `marketplace.json` from a CDN or a storage bucket, will Claude Desktop on 3P consider that a public host?**

It will if the address is on one of these file hosts or a subdomain of one: `githubusercontent.com`, `github.io`, `gitlab.io`, `bitbucket.io`, `codeberg.page`, `jsdelivr.net`, `unpkg.com`, `pages.dev`, `workers.dev`, `r2.dev`, `netlify.app`, `vercel.app`, `web.app`, `firebaseapp.com`, `cloudfront.net`, `digitaloceanspaces.com`, `amazonaws.com`, `amazonaws.com.cn`, `googleapis.com`, or `core.windows.net`.

A `url` plugin marketplace on a public host installs plugins automatically only when it's pinned, so set `manifestSha256` to the hex SHA-256 of your `marketplace.json`. Without that pin, the entry behaves as `"available"`, and users install the plugins they want.